**Output tokens in Claude content moderation**

Output tokens are the tokens Claude writes in its reply, and in a moderation system that reply is a verdict. In Anthropic's binary Python example, `moderate_message(message, unsafe_categories)`, Claude fills in this JSON shape:

```
{
"violation": <Boolean field denoting whether the message should be moderated>,
"categories": [Comma-separated list of violated categories],
"explanation": [Optional. Only include if there is a violation.]
}
```

A violation brings back the categories and a reason the message is unsafe. With no violation, the function returns `[]` and `None` alongside `contains_violation`.

Anthropic's cost estimate for a platform with 1 billion posts a month counts output for flagged messages. It assumes that 3% are flagged and that each flagged message produces 50 output tokens, for a total of 1.5B tokens, or 1,500 MTok (millions of tokens).

Price per token then decides the bill. The estimate charges $0.50/MTok for output on Claude Haiku 5.5, against $0.10/MTok for input, so its output line is $750. Claude Opus 5 and Claude Opus 4.8 share the same rates, $25.00/MTok for output and $5.00/MTok for input, and each has an output line of $37,500.

These amounts might differ from actual costs. They rest on Anthropic's batch processing prompt for moderation. A developer who wants fewer output tokens can remove the `explanation` field from the response, which cuts the count further.